Seeing how customers are billed involves three kinds of Sequence data that Claude can explore: billing schedules, products and price lists. Schedules are covered by the tools `listBillingSchedules` and `getBillingSchedule`, products by `listProducts` and `getProduct`, and prices by `listPrices`. These tools are part of the Sequence connector for Claude, whose marketplace listing titles the feature "Inspect billing setup."